**Q: We hooked Claude up to several servers, and the context window is already heavily used before the user has typed anything. Is that normal, and how much can we get back?**

It's a known problem called context bloat: tool definitions take up tokens before Claude does any work. A typical multiserver setup combining GitHub, Slack, Sentry, Grafana, and Splunk can spend about 55k tokens on definitions alone. The tool search tool on Claude Platform, available on Claude 4.5 and later models, typically shrinks that overhead by more than 85 percent. The saving comes from loading on demand. A given request tends to need 3–5 tools, so tool search brings in those few and leaves the remaining deferred definitions outside the context window.